**Choosing a permission level for a Claude project member**

A colleague who only needs to chat in a shared Claude project and read its contents, knowledge and instructions should get "Can view," which allows all of that but no editing. Someone who will change the instructions or knowledge, update member settings, or actively contribute needs "Can edit." On Enterprise plans, that higher level also covers adding project tags, a beta feature. Sharing itself requires a Team or Enterprise plan.